# How to write the WPF interop layer for Zoom Video SDK preview frames

These steps follow the Windows UI Integration Guide in the Zoom plugin from Anthropic's knowledge-work-plugins repository. The interop layer, `ZoomSDKInterop.cs`, sits between the WPF window and the C++/CLI wrapper, the bridge to the native SDK that delivers frames as Bitmaps.

**Step 1. Define WPF event arguments.** Derive `VideoFrameEventArgs` from `EventArgs` and give it a `BitmapSource Frame` property, replacing the Bitmap that WinForms uses, along with a `string UserId` property.

**Step 2. Write the converter.** A null bitmap returns null. Any other bitmap is saved as PNG into a `MemoryStream`, the stream is rewound to position 0, and a `BitmapImage` loads from it.

```csharp
private BitmapSource ConvertBitmapToBitmapSource(Bitmap bitmap) {
    if (bitmap == null) return null;

    using (var memory = new MemoryStream()) {
        bitmap.Save(memory, System.Drawing.Imaging.ImageFormat.Png);
        memory.Position = 0;

        var bitmapImage = new BitmapImage();
        bitmapImage.BeginInit();
        bitmapImage.StreamSource = memory;
        bitmapImage.CacheOption = BitmapCacheOption.OnLoad;
        bitmapImage.EndInit();
        bitmapImage.Freeze();  // Make thread-safe for WPF

        return bitmapImage;
    }
}
```

**Step 3. Keep the `Freeze()` call.** It makes the image thread-safe, so the frame can pass from one thread to another in WPF. The guide applies the same call to a `WriteableBitmap` in its alternative pattern.

**Step 4. Bridge the event.** Subscribe to the wrapper's `PreviewVideoReceived` event on `_sdkManager`, convert `e.Frame`, and raise the interop layer's own event of the same name, passing `"self"` with the converted frame.

```csharp
_sdkManager.PreviewVideoReceived += (sender, e) => {
    var wpfFrame = ConvertBitmapToBitmapSource(e.Frame);
    PreviewVideoReceived?.Invoke(this, new VideoFrameEventArgs(wpfFrame, "self"));
};
```